"Why did this one get stopped?" a manager at a yacht charter company asks, pointing at a blocked Claude request listed in the Activity Feed. The developer who runs the company's screening service has thousands of stored decisions and needs the right one.

The service is an AI security server for Inference hooks, a feature for Claude Enterprise organizations only, in which Anthropic posts each governed request to a company's endpoint for an allow or deny verdict. The lookup takes two steps:

1. Open the `inference_hooks_request_denied` activity in the Activity Feed and read its `reference_id`.
2. Search the server's own records for the verdict stored with that same `reference_id`.

The values match because the activity carries the `reference_id` that the server itself returned. The lookup works only if the server saved that value with the verdict when it answered.